**`from.model` and `to.model` in a Claude response**

`from.model` and `to.model` are fields of the `fallback` content block, which the Claude Messages API places in `content` for requests using the beta `fallbacks` parameter. The first names the model that declined and the second the model that continued. There is one block for each model that ran and declined during the turn. Sticky turns include no such block, so its absence does not prove the requested model, for example `claude-fable-5-2`, served the turn.

```bash
echo "$response" | jq -r '.content[] | select(.type == "fallback") | "\(.from.model) declined; \(.to.model) continued"'
```